**Term explained: "Providers" in Anthropic's Consumer Terms of Service (revision effective April 15, 2024)**

*Who the word covers.* "Providers" is a defined term in Anthropic's Consumer Terms of Service. When the revised terms took effect on April 15, 2024, Anthropic updated the definition to include four groups of parties connected to the company:

- affiliates
- licensors
- distributors
- service providers

"Service providers" is just one of the four entries, so reading the capitalized word "Providers" as a synonym for service providers alone would leave out Anthropic's affiliates, licensors and distributors.

*What status these parties have.* The same revision clarified that Providers are intended third-party beneficiaries of specified disclaimers and limitations of liability. The word "specified" sets the scope of that statement. It referred to particular disclaimers and particular limitations of liability, and it did not describe Providers as beneficiaries of the Consumer Terms of Service as a whole.

*Where to read more.* Anthropic reported both points in "Terms of Service Updates", a support article in the Anthropic Privacy Center that summarized the key changes effective April 15, 2024. Since that article gave only a summary, someone who wants the exact wording of the Providers definition, or of the disclaimers and liability limits involved, should follow Anthropic's recommendation and read the updated Terms of Service from start to finish.